An update to a scheduled deployment's `budget` in Claude Managed Agents (beta) takes effect only for runs that start after the change. The deployment copies its cap onto each session at launch, so a session that is already in progress continues under the cap it began with. That in-flight cap is not frozen, but it has to be changed through the session itself rather than through the deployment.